Deprecation history is where to find a date that Microsoft Foundry has of its own for a Claude model. In general, the dates on Anthropic's Model deprecations page apply to Foundry. That page also explains lifecycle terms, including Deprecated and Retired. Claude Opus 4.5 is an example of a model marked deprecated in the Foundry lineup.